Ending the list, or sitting just ahead of an `assistant` turn: those are the two valid positions, judged by what follows, for an operator instruction inserted in Claude API `messages`. A user message directly after the instruction satisfies neither option. The entry bound by this rule is the mid-conversation system message, which has the shape `{"role": "system", ...}` and is accepted only by models that support it.